**Q: I assumed adding Workload Identity Federation was purely an edit to my GitHub Actions workflow file. Is there anything to do on the Claude side?**

There is. Workload Identity Federation (WIF), which lets CI jobs, servers, and clusters call the Claude API with short-lived tokens, gets set up in the Claude Console (`platform.claude.com`), and the person who does it is an organization admin. If you don't hold that role, bring in someone who does.

Setup follows a guide specific to the identity provider, the service that gives your workload a signed token saying what it is. For your case, the admin follows the guide "Use WIF with GitHub Actions." A team on a different provider follows that provider's guide instead.